**Which compliance event shows that someone stripped a permission off one of our custom roles, and what's in it?**

Look for `rbac_role_permission_removed` in the activity feed of the Claude Compliance API, which you read with `GET /v1/compliance/activities`. This activity type records a permission being removed from an RBAC (role-based access control) custom role. Four string fields describe the change: `role_id` names the role, `action` is the action that had been permitted on the resource, `resource_id` points to that resource, and `resource_type` says what type of resource the permission applied to. The record also has an `actor`, plus the optional `id`, `created_at`, `organization_id` and `organization_uuid`. To fetch only these events:

```
GET /v1/compliance/activities?activity_types[]=rbac_role_permission_removed
```